**Q: What survives when tool-result clearing fires with `keep`?**

Tool-result clearing, a context-management feature of the Claude API, drops old, re-fetchable tool results while keeping the record that each call happened. When it fires with a `keep` value, only the last `keep` tool uses before that clearing hold on to their results. Results from earlier tool uses are cleared and replaced with placeholders.

Tool calls made at or after the turn of the clearing are untouched by that clearing, so their results stay in context. The window counts tool uses of every kind, not only file reads. For example, suppose an agent made six tool calls before a clearing with a `keep` of 2: the fifth and sixth results remain, and the first four are cleared.